**I thought a Claude plugin was either on for the whole org or off. Can just Legal get one?**

It can. Plugin sharing to groups lets admins override a plugin's org-wide availability for specific groups. A plugin is an installable package of skills and connectors, and group access determines which groups see it and which have it auto-installed. You could make a plugin available only to the Legal group. You could also auto-install a plugin for Engineering while keeping it hidden from everyone else. This group scoping is part of your governance posture, alongside the org-level User-created skills, Skill sharing and Publishing settings in Organization settings > Plugins & skills.